Someone attests to a security control, saves a comment, and sees it on the Security posture page. A Compliance API request for the organization's Security posture results still gives `null` for that `comment`, as for all others, because the endpoint returns no comments. The response reports `comments_status` as `not_enabled` or `not_permitted`. A `null` would mean "none, or saved moments ago" only under the schema's `available` value, which is defined but is not one of those two.